# Decision guide: which identifier links an agent proxy token event to another record?

The Claude Code agent proxy's identity-token activities in the Compliance API (`GET /v1/compliance/activities`) carry several identifiers that look alike and serve different joins. `ccr_agent_proxy_anthropic_oidc_token_minted` records a token being issued, and its `issuance_path` field says which record of the issuance the event is. `ccr_agent_proxy_anthropic_oidc_token_exchanged` records a token being traded for cloud credentials.

**To pair the two events for one mint, use `mint_jti`.** A mint that passes through the Claude Tag mint broker is written twice, once as the broker's report and once as the agent proxy's record, and this bare UUID is the same on both. No non-empty value is shared by two issued tokens. Mints that bypass the broker leave it empty, so it cannot join them.

**To count issuances, use `report_id`.** Take the `broker_report` events, the only ones that have the field, and count distinct values. A retried delivery repeats the same bare UUID, which lets duplicates of one report collapse into one issuance.

**To find the token a gateway or cloud provider received, use `token_jti`.** It is the `jti` claim inside the issued token and differs from `mint_jti`. Look for it on events whose `issuance_path` is `proxy_record` or `direct`. It is set for live sessions only, and only when the identifier could be read.

**To find the session in AWS CloudTrail, use `role_session_name`.** This field is on the exchanged activity. It matches the session name in the organization's own CloudTrail log, and `role_arn` beside it names the IAM role the token was exchanged for. Both are empty unless the target is "aws".